**Any way to restrict the folders people use with Claude in the Desktop app?**

Yes. The Claude Desktop admin controls in Organization settings let an organization's Owners limit which workspace folders people can use with Claude. According to Anthropic's changelog on claude.com, the folder limit arrived together with the ability for Owners to set the most-used Claude Desktop settings from Organization settings, without a device management push. Keep in mind that managing Desktop settings is in beta, and the plan it is offered on is Claude Enterprise.